Token counting on the Anthropic Go SDK's Bedrock client, through `Messages.CountTokens` or `Beta.Messages.CountTokens`, arrived in version 2.23.0 (2026-12-16) with a limit on which models it covered. Amazon Bedrock counted tokens for some models only, identified by foundation model ID. Any other model got a 400 response, and so did a `us.` inference profile ID.